The brand-voice-enforcement skill, part of Tribe AI's Brand Voice plugin for Claude Cowork, lists the requests it is intended for. These include content requests such as "write an email", "draft a proposal", "create a pitch deck", "write a LinkedIn post" and "write a Slack message". It also triggers on phrases like "on-brand", "write in our voice", "make this sound like us" and "this doesn't sound on-brand". Two jobs fall outside it: generating guidelines from scratch belongs to guideline-generation, and discovering brand materials belongs to discover-brand.